Anthropic's Claude Cowork product guide advises giving Claude Cowork a quick rundown of the people and projects that matter before it begins triaging an inbox. According to the guide, this helps it sort signal from noise far more accurately than category rules alone. Without that context, Claude has to guess at importance from sender domains and subject lines, an approach the guide says works for obvious cases but misses the nuance.